Between house showings, a real estate agent asks Claude on her iPhone to reply to buyers from her Google inbox. She wants to read every message before it goes out and can't see where to require that.

The setting is **Permission mode**, which affects whether Claude asks before the Gmail connector changes email. If the message box has this setting, she selects **Manual**, a label that can also read **Manually approve**. In Claude for iOS and Android, she selects **+** to find it.

One check isn't enough, because new conversations can start in **Auto**. In that mode Claude can use a tool set to **Needs approval** without asking, unless an automated check flags the action as risky. She should confirm **Manual** before requesting a change, and keep the Gmail tools that make changes at **Needs approval** under **Tool permissions**.